**Q: We're on Claude Enterprise, and finance wants to see our Claude spend day by day. Is there an API for that?**

Yes. The Claude API's Get Cost Over Time endpoint, `GET /v1/organizations/analytics/cost_report`, returns cost in USD across a date range. It divides the range into time buckets of a minute, an hour or a day, and you can break each bucket down by one or more `group_by[]` dimensions, such as model or cost type.

```http
GET /v1/organizations/analytics/cost_report?starting_at=2026-03-01T00:00:00Z&bucket_width=1d&group_by[]=model
```

Access has two conditions: the organization must be on a Claude Enterprise plan, and the API key must carry the `read:analytics` scope. This endpoint is a legacy report, so a new integration should use `GET /v1/organizations/analytics/cost` in the Usage and Cost Analytics API.